**Displaying the whole sentence when Claude returns only its end**

An app that wants to show `The answer is (C` may receive this from Claude Opus 4.5 (`claude-opus-4-5-20251101`) through the Messages API:

```json
"content": [{"type": "text", "text": "C"}]
```

Nothing was lost. The words `The answer is (` came from the app itself, sent as the last `assistant` message, and the response carries just what Claude added afterward. Concatenating the sent text with the `text` value rebuilds the sentence. This is how a prefill behaves on the models that accept one, which are unretired Claude 4.5 and earlier models.